**Why did this eval run score low?**

When a run of a Claude Code plugin eval gets a poor score, the answer is in the run's failed graders, the checks it didn't pass. The `claude plugin eval` HTML report opens these automatically and shows their explanations, and for an `llm` grader it adds how the judge model voted and what evidence it saw. You find them within the case, where each run marks its graders with pass or fail chips; runs with the plugin appear above the baseline runs made without it.